`evaluated_permission` on an `agent.custom_tool_use` event in Claude Managed Agents tells the client whether a custom tool call may run. When the value is `ask`, the SDK's session tool runner (Python, TypeScript, Go) does not make the decision. The application's own event loop allows or denies the call by sending a `user.tool_confirmation`, and the latest SDK holds the call until that arrives. Tools set to `always_ask` are not the only source of these events, since the `auto` permission policy can return `ask` as well. An older SDK can run every call, even a denied one.